The `skills/docx`, `skills/pdf`, `skills/pptx` and `skills/xlsx` subfolders of the anthropics/skills repository contain the document creation and editing skills that power Claude's document capabilities under the hood. According to the repository's README, these four are also open source (Apache 2.0). Anthropic explains that it shared them with developers as a reference for more complex skills that are actively used in a production AI application.